# Reviewing what Claude runs in Claude Code's Code Mode

In an ordinary Claude Code session, Claude requests Bash, Read, or Edit calls directly and reads each result before choosing its next step. The experimental Code Mode feature changes the unit of work: Claude writes JavaScript that makes several calls, and Claude Code runs it in the session. This review looks at code that a supported model (Claude Opus 5.5, Sonnet 5.5, Haiku 5.5, Fable 5.2, or later) might write when asked to raise a retry limit.

```javascript
const files = await $`rg -l "function retryPolicy" src`.text();
const target = files.trim().split("\n")[0];
await edit(target, "maxAttempts: 3", "maxAttempts: 5");
({ edited: target, tests: $`npm test -- retryPolicy`.nothrow() });
```

**Comment 1: finding the code.** The conversation displays tool calls, such as this edit's diff, but not the script. Press `Ctrl+O` for the transcript viewer and look for a collapsed **Code** row, which carries a hint for expanding it.

**Comment 2: scope.** These four lines locate a file, change it, and run tests. The final expression hands the file's path and the test output back to Claude.

**Comment 3: auto mode.** The classifier in auto mode reviews the code. It doesn't review the search, the edit, and the test run as individual tool calls.

**Comment 4: hooks.** If a `PreToolUse` hook, which runs before a tool call, covers the edit, its failure behavior matters. By default, the call is refused when the hook doesn't finish. When the hook fails in some other way, the call can still run, so a failed hook doesn't always mean a blocked edit.